`maxTurns` and `background` are optional fields of `AgentDefinition`, the TypeScript Agent SDK type that configures a programmatically defined subagent. `maxTurns` is a number: the maximum count of agentic turns before the agent stops, where a turn is an API round-trip. `background` is a boolean that runs the agent as a non-blocking background task when it is invoked.

```typescript
const agent: AgentDefinition = {
  description: "Use for dependency audits",
  prompt: "You audit dependencies.",
  maxTurns: 10,
  background: true
};
```